Seeing `AnthropicVertex` in a program means it talks to Claude on Google Vertex AI, also called Claude Models on Google Cloud (Google managed). Google operates that service with its own endpoints, its own request format and its own feature set. `AnthropicVertex` is not the client for Claude Models on Google Cloud (Anthropic managed), the offering that Anthropic runs. That product has separate clients, currently in beta, named `AnthropicGoogleCloud` in both Python and TypeScript.